**I'm new to reviewing plugins for our company. Is there a quick indicator of how much a plugin can touch?**

Look at `reach` in the Plugins API, which is available to Claude Enterprise organizations. This field condenses into one value how far a plugin version reaches on members' machines and beyond:

- `remote`: the version declares an MCP server, a CLI, or something that counts as one, regardless of what else it declares.
- `privileged`: the version is not `remote`, but it meets at least one privileged condition (declaring a hook is one), or the server could not rule such a condition out.
- `contained`: the version is neither of those. Typically it holds only skills, commands, and agents, and none of its files meets a privileged condition.